A Windows developer, Ingrid, asks Claude Code to move into a git worktree for a release branch. On entry, a list of blocked actions appears, and PowerShell is suddenly off. She suspects a broken install.

The likelier cause is the worktree's own permission rules. Claude Code 2.1.361 (January 6, 2027) changed `EnterWorktree`, which takes Claude into a worktree, to apply that worktree's `permissions.deny` rules on entry and to name all of them except edit rules. On Windows, a Bash deny rule there turns PowerShell off.

Ingrid should look through the worktree's `permissions.deny` rules for a Bash deny. She should also read the settings themselves rather than rely only on the named list, because deny rules for edits are applied without being named.